**If I let Claude run grow-pipeline, can it start emailing prospects or changing my CRM without asking me?**

No. The grow-pipeline skill in Anthropic's small-business plugin (GitHub repository anthropics/knowledge-work-plugins) lists approval gates that must hold during every run. Outreach does not send until you give an explicit approval for that batch, and until then every message stays a draft. Nothing is written to the CRM (your customer database, such as HubSpot) without a yes from you. The skill also forbids creating a deal unprompted, so Claude is instructed never to open a new deal record on its own initiative. Each of these is written as a fixed gate in the skill's instructions.